**Reminder approval**

A reminder in Claude Desktop on third-party (3P), available in tasks in the Claude tab from version 20.12914.0, is something Claude sets so that work resumes in the same task at a later time. Claude sets it without asking the user. The work that follows the reminder is treated differently: it runs in the task's permission mode, and any approval prompts that it raises wait for the user to answer them.